**`agent()` prompts under auto mode**

The prompt that a Claude Code dynamic workflow script passes to `agent()`, the call that spawns one subagent, gets special treatment in auto mode. Auto mode is the permission mode in which a classifier reviews actions. When the classifier looks at what that subagent does, the `agent()` prompt does not count as a request from you. The reason is that Claude Code marks the prompt as text the script computed.